Nothing prints. A gardening-advice widget written in Ruby gets a response from the Claude API, yet its filter `block.type == "text"` never matches. When the author removes the filter, the script crashes with NoMethodError.

Both symptoms come from the shape of `message.content` in the Anthropic Ruby SDK. It is an array of polymorphic block objects, meaning that entries can be of different classes: TextBlock, ThinkingBlock, ToolUseBlock and others. Two rules follow:

- `.type` returns a Symbol, so the comparison must use `:text`. The String `"text"` won't match.
- `.text` raises NoMethodError on any entry that isn't a TextBlock, so the type check has to come first.

The working loop combines them:

```ruby
message.content.each do |block|
  puts block.text if block.type == :text
end
```

With it, the widget prints Claude's advice on pruning roses and skips blocks of every other kind.